**A conversation about the Default Workspace**

Two engineers at a Claude Platform vendor were preparing for end customers (the vendor's own customers) to apply to Anthropic for zero data retention (ZDR) on Covered Models.

"All our traffic runs in the Default Workspace," said Ines. "Can our admin accept the Platform Zero Data Retention terms today, and we split things up next month?"

"No," said Tomas. "Once the terms are accepted, ZDR access for the models they cover turns on in every workspace without 30-day retention, and the Default Workspace is one of those. Customers Anthropic hasn't approved would get ZDR."

"So what do we build first?"

"Two workspaces, created and tested. One has ZDR, for eligible customers. The other has 30-day retention, for everyone else."

"Eligible meaning the ones we expect to qualify?"

"Meaning Anthropic approved them. Until that happens, all of a customer's requests to models under the terms go through the 30-day workspace."

Ines mentioned that Anthropic had given them a later date for one of their two models. "Doesn't that buy us time?"

"For that model, yes. We separate its traffic by that date. If we want ZDR on it earlier, we have to accept the terms. But our other model is covered by the terms too, so its traffic has to be separated before we accept. Skipping separation is open only to a vendor that uses nothing but a model with a later date."

"And our Enterprise Frontier Safeguards approval is still pending."

"Anthropic must approve our company for it, but the terms can be accepted before that approval arrives."